**How to move an app off Claude Opus 4.5 on the Claude API**

Requests to Claude Opus 4.5 fail on a platform once the model retires there, so the work below has to be finished before the retirement date. These steps follow the guidance in Anthropic's deprecation notice of November 23, 2026.

**1. Find every place where the model is set.** Anthropic advised users to change Claude Opus 4.5 anywhere they have set it. On the Claude API, the model is identified in requests by a model ID, and the ID to look for is:

```
claude-opus-4-5-20251101
```

**2. Replace the model ID.** Change the model in your Claude API requests to:

```
claude-opus-5-5
```

Both strings apply to the Claude API. Other platforms use their own model IDs, so an app that reaches Claude through another platform needs that platform's identifier.

**3. Ask your administrator about settings they made.** A model may have been set by an administrator and not by you. The notice told users to ask their administrator to change any model that the administrator set.

**4. Test the remaining changes.** Swapping the ID is only part of the move. Anthropic's notice stated that the migration guide lists the other changes to test before retirement. Work through that list while there is still time.

**5. Finish before the deadline.** For the Claude API, the notice gave January 22, 2027 as the retirement date. Any request that still names `claude-opus-4-5-20251101` on the Claude API after retirement will fail.